**We built a better Bundle and want to promote it to be the on-call Bundle in Claude Tag. Possible in read-only mode?**

Not by hand while the mode is on. Turning a normal Bundle into the on-call Bundle is refused, and so is turning the on-call Bundle back into a normal one. An organization owner gets the same refusal.

The lock covers only that conversion. People can still attach, detach, and delete the existing on-call Bundle wherever it is attached, and owners and Claude Tag admins can still change what a Bundle holds. These rules govern manual changes in claude.ai and Slack, and they come with the Claude Tag API, which is in beta for Claude Enterprise organizations only.